The project ID and workspace ID are set, Google Application Default Credentials are ready, and yet the `ant` CLI isn't using its settings for Claude Models on Google Cloud (Anthropic managed). Look for something that can outrank them: Anthropic's federation variables, a configuration profile, an authentication token, or an API key. Such competing settings are meant to stay unset. Afterward, check for `(active)` on the `Google Cloud` row printed by `ant auth status`, and give that command the same flags if flags are how the IDs were supplied.